**"Admin access needed" when I go to link a cloud account in Anthropic's Verification Portal. I belong to a few organizations. What do I check, in what order?**

Check the organization first, then your role.

1. Confirm that you're signed in to the organization that you want to link from. If you're in a different one, open the Verification Portal in the right organization.
2. If the organization is correct and you have a role that can link accounts, click **Try again**.
3. If the organization is correct but you don't have such a role, ask someone who has it to link the account.

Belonging to several organizations makes the first check the one to do carefully.